**Q: We want to put the MCP Inspector on a box in the office for the whole team. It's an internal network, so we can just switch the token check off, right?**

No. Keep authentication on however you host it. `DANGEROUSLY_OMIT_AUTH` must not be set on any MCP Inspector that someone other than you can reach, and a shared office machine falls squarely in that category.

The Inspector's backend spawns processes, and out of the box it binds only the loopback address `127.0.0.1`. Moving it onto a network is supported, but treat that move as a deliberate decision, and leave authentication in place whether the setup is a LAN address, a reverse proxy or a container.